**Our test traffic and customer traffic share a Claude workspace. If EFS gets turned on there, does it cover both?**

Yes. Enterprise Frontier Safeguards (EFS) is scoped to the workspace: once a workspace has it on, EFS applies to every request in that workspace, test calls included. For those requests, safety data goes to a bucket that you or the customer holds. Traffic that should run without EFS needs a workspace where it's off.

The key works at the same level. A customer-managed key encrypts that workspace's data, and it's optional, so a workspace uses a key only if its holder has one. Offering EFS to your customers is in beta and requires Anthropic's approval.